**There's no "Agent Platform" option at the Claude Code login prompt. What do I pick?**

Pick **3rd-party platform**, then **Google Vertex AI**. The login prompt still uses that older label for Google Cloud's Agent Platform, so it is the right choice even though the name differs.

Start Claude Code to reach the prompt:

```bash
claude
```

Already signed in? Run `/login` inside Claude Code, and the same menu opens. Either route starts the Agent Platform login wizard. Before you begin, your GCP project needs Google Cloud's Agent Platform API enabled and access requested for the Claude models you want. This sign-in flow is not for Claude Models on Google Cloud (Anthropic managed), which follows different setup steps.